**What should guide revisions to an Agent Skill after the first draft?**

*My plan was to reread `SKILL.md` and polish whatever looks weak to me.*

Rereading only tests your assumptions. An Agent Skill (instructions in `SKILL.md` plus any bundled files) should be refined from evidence of how Claude really moves through it during practical use. Give Claude tasks with the Skill loaded and look for four signals:

1. **Unexpected exploration paths:** files get read in an order you didn't foresee.
2. **Missed connections:** references to important files aren't followed.
3. **Overreliance on certain sections:** one file is read again and again.
4. **Ignored content:** a bundled file is never accessed.

Base each edit on what you observed, not on what you guessed Claude would do.